An implementor who needs to know what the Model Context Protocol (MCP) formally requires, as opposed to implementation guides and examples, should turn to the specification itself. For version 2026-07-28, those authoritative requirements rest on a schema written in TypeScript. That schema is `schema/2026-07-28/schema.ts`, found in the GitHub repository `modelcontextprotocol/specification`. Guides and examples are published at modelcontextprotocol.io.